**Worked example: planning and building a meeting recorder with the Zoom Plugin**

A developer wants a bot that records Zoom meetings and has loaded the Zoom Plugin, the partner-built Claude plugin in the `anthropics/knowledge-work-plugins` GitHub repository. The plugin's workflows are `SKILL.md` files under `skills/`. One possible path through them follows.

**Step 1: enter through a workflow.** The `skills/` tree holds both workflow skills and product-specific folders. The plugin treats the workflow skills as the front door and the product folders as references that support them, so the developer does not begin by browsing product material. The default routing entry point is `skills/start/SKILL.md`, and the developer begins there.

**Step 2: settle the product.** Not yet sure which Zoom developer product suits a recorder, the developer turns to `skills/plan-zoom-product/SKILL.md`, which exists to make that pick.

**Step 3: shape the plan.** The recorder is still only an idea. The second planning skill, `skills/plan-zoom-integration/SKILL.md`, converts an idea into an implementation plan.

**Step 4: choose the build skill.** Two build entry skills are available. `skills/build-zoom-bot/SKILL.md` implements a meeting bot or recorder, so it matches this project. Had the goal been an embedded or managed meeting app, `skills/build-zoom-meeting-app/SKILL.md` would have been the match.

The skills used, in this example's order:

```
skills/start/SKILL.md
skills/plan-zoom-product/SKILL.md
skills/plan-zoom-integration/SKILL.md
skills/build-zoom-bot/SKILL.md
```

When a product detail is needed along the way, the product-specific folders supply it.